**I listed my skill in the plugin manifest as the path to its `SKILL.md`. Isn't that the natural thing to point at?**

It looks natural, but Claude Code expects each `skills` entry in a plugin manifest to name a directory that contains `SKILL.md`, not the file itself. Pointing at the file makes `claude plugin validate` print:

```text
Path is a file; skills entries must be directories containing SKILL.md
```

Change the entry to the parent directory. For example, an entry of `skills/review/SKILL.md` should become `skills/review`. If your `SKILL.md` sits at the root of the plugin, use `.` as the entry. Then run the validator again to confirm the error is gone.